The `anthropic-user-profile-id` header attributes a Claude API request to one of your end customers. Its value is the `uprof_` ID of that customer's user profile, not the identifier you use for them internally, and it goes on every request you make for them. Without an ID, the request isn't attributed to any end customer. With a malformed or unrecognized ID, the Claude API rejects the request with a `400`.

```text
anthropic-user-profile-id: uprof_011CZkZCu8hGbp5mYRQgUmz9
```